**Does the daily Security posture check on the Compliance API have a blind spot?**

Yes. The check compares the attestation activities your SIEM stored from the Activity Feed with the Security posture endpoint's current results. It cannot detect a missing activity when the attestation is on an automatic control and the response leaves that attestation out. In that situation the response offers either no sign of the attestation at all, or only the `status` `failed`, which looks like the status the automatic check gives. A run with no mismatches therefore doesn't prove that your store holds every attestation activity.